**Case walkthrough: Claude Code and a dashboard that breaks on tablets**

To illustrate responsive refactoring, Anthropic's article "Build responsive web layouts" (October 10, 2025) described an example product dashboard with three faults on tablet viewports. The navigation overlapped the content, the cards didn't reflow properly, and the sidebar pushed the main content off-screen.

The article presents Claude Code, Anthropic's command-line tool, as a systematic refactoring partner for cases where responsive issues span multiple stylesheets or an entire application. Unlike browser-based tools, it explores the project's file structure, finds viewport-specific problems across multiple files, and proposes fixes that maintain the existing architecture. On the dashboard, the work ran in four steps.

1. **Audit existing layouts.** Claude Code scanned `layout.css` for fixed-width styles and layout patterns that cause overflow on smaller screens. It found 3 specific issues and reported them with line numbers and recommendations.
2. **Implement targeted fixes.** Fixed widths were replaced with responsive alternatives: `max-width`, flex basis, and `grid-template-columns` with `auto-fit`. Claude Code also added media queries for breakpoint-specific adjustments.
3. **Verify the fixes work.** The updated styles were tested at viewport sizes of 320px and 512px, to confirm that nothing overflowed horizontally and that the layout responded correctly at each breakpoint.
4. **Test across viewport ranges.** Last came a Playwright test suite, generated by Claude Code, that validates responsive behavior across real device sizes: iPhone SE, iPhone 12, iPad, iPad Pro and Desktop.

The two testing steps had different purposes. The third confirmed that the new CSS behaved correctly, while the fourth left a suite meant to prevent future regressions.